**`inference_geo` moves one level down in Managed Agents**

`inference_geo` picks the geography that serves model requests, and its location depends on the API. The Messages API reads it as a top-level request parameter. Claude Managed Agents always expects it nested within the `model` object and never at the top level. An agent definition therefore carries it like this:

```json
{
  "name": "Release notes writer",
  "model": {"id": "claude-opus-5-6", "inference_geo": "us"}
}
```

Code migrated from Messages requests has to relocate the parameter accordingly.